Customer Overlap is one of three buckets in Strategic Fit Analysis, part of the Corporate Development tear sheet that S&P Global's tear-sheet skill (anthropics/financial-services) produces for acquisition targets. It asks whether the target's customers also buy from the acquirer or from the acquirer's industry. The skill's reference notes two consequences of shared customers: cross-selling becomes easier, and channel conflict becomes a risk. Claude is told to name the shared relationships and explain their implications.